Mateo is writing a validator for the documents that remote MCP servers publish about themselves. He has been inferring field names from a few samples found online, and he wants the real definitions and some test cases.

Those documents are MCP Server Cards, and their definitions live outside the proposal that chartered them. Per SEP-2127 (created 2026-01-21, now Final), the extension is incubated in the `modelcontextprotocol/experimental-ext-server-card` repository, graduating to `ext-server-card` on acceptance.

There Mateo finds the TypeScript schema, which is the source of truth, and the JSON Schema generated from it. Valid and invalid example documents, exercised by a validation script, give him test cases. The repository's discovery documentation holds the full threat model and the normative CORS, caching and transport requirements. He should follow the current, versioned extension specification, not the snapshot reviewed for SEP-2127.